**Running MCP tunnel setup with or without a token on Docker Compose**

Two commands run setup for a Claude Enterprise MCP tunnel, both in the first host's deployment directory. When no token is needed, such as with your own certificate authority (CA), `docker compose run --rm -T setup` is enough. Otherwise, or after getting a new setup token, supply it through `API_TOKEN`:

```bash
(
  printf 'Setup token: '; read -rs API_TOKEN; echo
  export API_TOKEN
  docker compose run --rm -T -e API_TOKEN setup </dev/null
)
```

Look for `init completed successfully` at the end of the log. The `setup` component stores its CA and the proxy's server certificate in `data/`, retaining a CA already present. For research preview tunnels, this requires release 3.0.0 or later.